"Worst case, it just says no again," a developer at a chess-coaching site tells a teammate who offers to repeat a blocked save from her own account.

The worst case is actually a yes. On the Security posture page in claude.ai, an attestation can carry a stored comment that the organization can no longer see because of its data-handling settings. The page may refuse a save after **Attest** is clicked, and it can refuse again on a later try. In some cases, though, it does not refuse, and saving the attestation again can then delete the comment without showing it first. For that reason the developer should not repeat the save, and the teammate should not attempt it either. The step to take is contacting the Anthropic account team, leaving the attestation uncleared.